A team lead wants certain links to show up as small badges at the bottom of Claude Code, chosen by pattern, and she would like to roll the same setup out to everyone in her organization instead of asking each person to configure it.

Claude Code 2.1.176 (June 12, 2026) added the `footerLinksRegexes` setting for this purpose. It provides link badges in the footer row, matched by regular expressions.

The setting can be configured in two places: user settings or managed settings. An individual developer who wants badges for personal use puts `footerLinksRegexes` in user settings. For the organization-wide rollout she has in mind, managed settings are the fit. Either way, the installation must be version 2.1.176 or later, which `claude --version` reports.